`lead-finder` and `lead-triage` are two skills in Anthropic's Small Business plugin. The plugin's connector map, which the `smb-router` skill uses to avoid recommending something that will partially fail, says `lead-finder` requires Apollo or Clay for its connected path, optionally uses HubSpot, and falls back to web research plus a customer CSV. For `lead-triage`, the required connector is HubSpot, and the optional ones are Apollo, Calendar, Clay, and Gmail or Microsoft 365. Its zero-connector fallback is a pasted or uploaded lead list. "Required" applies only to the connected path, because the fallback is always available.